Agents that run product, marketing, sales, ops or HR work, or a custom business app, can use a database and operations layer beneath them. The product that claims this role in the Claude plugin marketplace is Airtable. The characterization comes from the Airtable plugin's own listing on claude.com, which opens by positioning Airtable as that layer for a user's agents in any of those six cases.